On call at a webinar company, Sofia sees that a Zoom API request failed, but her logs only say that something went wrong. She needs the status code, the address that was called and what Zoom sent back.

The Zoom plugin for Claude, a partner-built plugin in Anthropic's knowledge-work-plugins repository, covers this in its testing and development guide. Its axios response interceptor, code that runs on each response, takes an error handler as its second argument:

```javascript
axios.interceptors.response.use(
  response => {
    console.log(`<- ${response.status} ${response.config.url}`);
    return response;
  },
  error => {
    console.error(`<- ${error.response?.status} ${error.config?.url}`);
    console.error('Error:', error.response?.data);
    throw error;
  }
);
```

The handler logs `error.response?.status` and `error.config?.url` on one line, then the error body from `error.response?.data`. Finally it rethrows the error, so the code that made the call still receives the failure after Sofia's details are logged.